Finding a dataset in Qlik Cloud and then checking its schema, profile or trust score is work that can be done from Claude. Searching and exploring are not limited to datasets, since apps and data products are covered too. These search and inspection abilities come from Qlik, the Claude Marketplace listing that links Claude with a user's Qlik Cloud tenant.